**Briefing: settings that govern matter isolation in the ip-legal plugin**

The matter-workspace skill in the ip-legal plugin, part of Anthropic's claude-for-legal repository, separates one matter's context from another's. Three settings shape that separation. Two are in the practice-level CLAUDE.md, which is the practice profile, and one is chosen for each matter.

**`Enabled`.** This setting sits under `## Matter workspaces`, and the default state is off. In-house users run at practice level only. Workspaces are turned on for private-practice users at cold-start, the interview that writes the profile, or by editing that section of the file. With `Enabled` at `✗`, the skill instructs Claude not to run it and not to error, because a disabled state is what in-house users are expected to have. Claude is to explain the state instead, in a message that begins: "Matter workspaces are off — you're configured as an in-house practice with one client, so the plugin works from practice-level context automatically." Users who actually work across multiple clients are pointed to `/ip-legal:cold-start-interview --redo`, where they select a private-practice setting.

**`Cross-matter context`.** According to the skill, it never reads across matters unless this setting is `on` in the practice-level CLAUDE.md.

**Confidentiality level.** Each matter receives a level during the intake for `/ip-legal:matter-workspace new <slug>`, where the slug is the matter's short name. The options are standard, heightened and clean-team. A heightened matter prompts extra care in cross-matter settings. The clean-team level is common in patent freedom-to-operate (FTO) work.